New work cannot be handed to a Claude Managed Agents session that has reached its budget cap. An attempt to do so, such as a follow-up `user.message`, is not queued for later; it comes back as HTTP 400. Reading that error shows what the session will take in this state, since it lists four event types: `user.tool_confirmation`, `user.tool_result`, `user.custom_tool_result` and `user.interrupt`. These four are known as settle events.